A colleague messages a senior engineer: "Our phone integration is broken, can you look?" The engineer has no idea yet which part of the system is involved or which credentials it uses.

The phone reference in the Zoom plugin for Claude (partner-built, in the anthropics/knowledge-work-plugins repository) opens with "Fast Routing Questions" to ask first about a Zoom Phone problem. Two of them apply here. The first is the integration surface, meaning the way the app connects to Zoom Phone: Smart Embed, the Phone REST API, webhooks, or URI launch through `zoomphonecall://` or `zoomphonesms://`. The second is the app and auth type, which is either Server-to-Server OAuth or user OAuth, together with who the token is acting as. The engineer should get both answers from the colleague before debugging anything.